Players of a text adventure game can ask a shopkeeper character what an item costs. The developer prompted Claude to print a marker like `PRICE(sword)` whenever it needed a number, and a regular expression picks the marker out of the dialogue. The pattern breaks whenever the wording drifts.

Claude Platform covers this with tool use, also known as function calling. It connects Claude to external tools and APIs by letting it call functions, either ones the developer defines or ones Anthropic provides. The developer describes a price lookup as a tool in the Claude API request. Claude weighs the player's message against that tool's description to decide whether a call is needed, and when it is, Claude returns a structured call. The game runs that call itself, because a developer-defined function is a client tool. A tool that Anthropic runs is called a server tool.